**Q: I operate a fleet of Claude Code self-hosted runners. What's the exact order of operations in a drain, and does it clean up every process a session launched?**

A drain, the graceful shutdown that follows `SIGTERM`, runs three steps:

1. The runner waits up to `--drain-wait-sec` seconds, `0` by default, for turns still running to finish.
2. It terminates each session's process tree, including any command Claude was still running.
3. It runs the `post-session` lifecycle hook.

It doesn't end every process. Step 2 skips a process still running after its shell command exited, such as a service that daemonized. Destroying the container or VM ends that process, which is one effect of running each runner in an ephemeral container. Self-hosted environments are in public beta on Team and Enterprise plans.